**429 handling for fast mode traffic**

Fast mode on the Claude API (the `speed` request field) needs a plan for 429 rate-limit errors. Two details from the Fast Mode documentation shape that plan: how fast mode is rate-limited, and whether fast and standard speed share cached prefixes, the prompt beginnings kept by prompt caching. The second detail decides what a fallback costs. Where the prefixes are not shared, a request that drops to standard speed after a 429 finds nothing cached for it and begins from a cold prompt cache.